Error messages such as "invalid access token", "does not contain scopes" and "access token is expired" are registered as trigger phrases for one skill in the Zoom plugin of Anthropic's knowledge-work-plugins repository. The same list holds API terms, among them "rest api", "zoom api", "api create meeting", "/v2/meetings", "recordings api", "server-to-server oauth", "account_credentials", "webhook verification", "crc" and "download_url". All of these phrases belong to `build-zoom-rest-api-app`, the plugin's reference skill for the Zoom REST API.